**`archived_at` and the actor fields of a federation rule**

`archived_at` is a date-time field, or null, on the beta Claude API object `BetaFederationRule`. When it is set, the rule is archived and rejects token exchange. Three further fields record who acted on the rule: `archived_by_actor_id` for archiving, `created_by_actor_id` for creation and `updated_by_actor_id` for the latest update. Each holds a tagged ID starting with `user_` or `svac_`, or null.